An application already written around Anthropic's ordinary SDK client can keep that client class when it calls Claude on Amazon Bedrock's `bedrock-mantle` endpoint, provided it authenticates with a bearer token. The token goes where the API key normally goes, in `api_key`, and the address `https://bedrock-mantle.{region}.api.aws/anthropic` goes in `base_url` on the `Anthropic` client. The shortcut stops at bearer tokens. An application that needs SigV4, the AWS request-signing scheme, cannot use the standard client for Claude in Amazon Bedrock and has to use `AnthropicBedrockMantle` or its equivalent in another language.